# Design note: leaving no local transcript after a fresh Agent SDK session

**Goal.** A service built on the Claude Agent SDK for TypeScript mirrors transcripts to a session store (a `SessionStore` adapter) and should not leave a fresh session's transcript on local disk.

**Rejected: `persistSession: false`.** The Claude Code subprocess writes transcript entries to local disk, and only then does the SDK forward them to the store's `append()`. This TypeScript option disables those local writes, so the SDK throws at startup when it appears together with a store. Python has no such option.

**Chosen: a temp config directory.** Set `CLAUDE_CONFIG_DIR` in `options.env` to a new, private temp directory. The `env` option replaces the subprocess environment, so `process.env` must be spread in. Below, `store` is the adapter, `tempDir` is that directory's path and `apiKey` is an API key:

```typescript
import { query } from "@anthropic-ai/claude-agent-sdk";

for await (const message of query({
  prompt: "Hello!",
  options: {
    sessionStore: store,
    env: {
      ...process.env,
      CLAUDE_CONFIG_DIR: tempDir,
      ANTHROPIC_API_KEY: apiKey,
    },
  },
})) {
  // ...
}
```

**Scope.** Runs resumed from the store already delete their local copy, so they can omit the setting.

**Authentication.** Under a temp `CLAUDE_CONFIG_DIR`, a claude.ai login or an `apiKeyHelper` in the user `settings.json` ends in `Not logged in`. This design sets `ANTHROPIC_API_KEY` in `env`. Two alternatives exist. Someone who runs the agent themselves under their own Claude subscription can put a long-lived token from `claude setup-token` into `CLAUDE_CODE_OAUTH_TOKEN` in `env`. The sign-in files in the usual config directory, such as OAuth credentials or that `settings.json`, can also be copied into the temp directory.